An administrator inherits three GKE clusters, one Autopilot and two Standard, and has to install agent sandboxes on each without knowing how they resolve names.

The `cma-sandboxes` Helm chart for self-hosted Claude Managed Agents sandboxes needs that answer in `gke.dns`, which tells it how a GKE cluster serves DNS. It takes three values:

- `kubeDns`, the chart's default
- `cloudDns`, for Cloud DNS for GKE, which Autopilot clusters use
- `nodeLocalCache`, for a Standard cluster on kube-dns that runs NodeLocal DNSCache

The Autopilot cluster gets `cloudDns`. For each Standard cluster, the administrator runs:

```sh
gcloud container clusters describe CLUSTER --format 'value(addonsConfig.dnsCacheConfig.enabled)'
```

`True` means the cluster runs NodeLocal DNSCache. On kube-dns it then needs `nodeLocalCache`, which Helm accepts only together with `gke.kubeDnsUpstreamIP`.